**What Get Bundle Credential returns on HTTP 200**

Get Bundle Credential, the beta Claude API endpoint for one credential of a Claude Tag Bundle, answers a successful call with HTTP 200 and a `BetaClaudeTagBundleCredential` object. Anthropic's example response has eleven fields: `id`, `allowed_hosts`, `auth`, `bundle_id`, `created_at`, `display_name`, `last_used_at`, `path_prefixes`, `read_only`, `type` and `updated_at`. The value of `type` in it is `"bundle_credential"`.